**A connector's audience**

A connector in Claude for Government, which links Claude to an external service's Model Context Protocol (MCP) server, reaches the people whose settings the administrator is editing at the moment it is added. That can be everyone in the tenant, everyone in an organization, or the members of one directory group. In all three cases, delivery is limited to the products the administrator selects, and the connector carries the tool policy the administrator sets, which determines which of the server's tools are available to members.